`--variant`, `--model`, `--reps` and `--timeout-s` make up the command-line surface of `runner-scaffold.mjs`, the eval runner template in the Claude API skill. A variant is one version of the Claude app under test, stored in a directory named `baseline` or `v<N>`. The flags already match what the hillclimb loop (`/claude-api hillclimb`, which adds variants over successive rounds) expects. Running a later variant such as `v2` therefore takes a single flag, and the runner needs no refactor.